Hundreds of stale security items were cleared in days by teams that aimed a model at their backlog of open findings left by earlier scanners, earlier models and bug-bounty intake. Several teams also told Anthropic what goes wrong with unfiltered output: when most findings in a batch cannot be exploited, product engineers stop trusting the reports and give up. To avoid swamping those engineers, the teams put critical and high findings first. Anthropic published these accounts on May 27, 2026 in its Claude Opus guide "Using LLMs to secure source code."